Upside, most likely and downside outcomes each receive a word budget in the final research report: 500-700 words for the Bull Case, 300-500 for the Base Case, 500-700 for the Bear Case, and 200-300 to compare them. Bull discusses catalysts and Bear discusses downside triggers, both with parameters, probability and valuation, while Base states a rationale. A comparison chart and a Bull/Base/Bear table of key metrics from the financial model's Scenarios tab accompany the text. Task 5 of the initiating-coverage skill in Anthropic's financial-services repository calls this 1,500-2,000 word piece Scenario Analysis and marks it critical.